Host git authentication is one of two ways to authenticate git in the `checkout` hook of a Claude Code self-hosted runner. The hook, which runs in place of the runner's built-in clone and fetch, uses whatever git authentication the runner host already has, such as an SSH agent, a credential helper, or `.netrc`. It serves as the fallback to the other method, a per-session clone credential issued for the session's identity. Self-hosted environments are in public beta on Team and Enterprise plans.